**Decision guide: Internal use or Customer use for Enterprise Frontier Safeguards**

Before you accept the terms for Enterprise Frontier Safeguards (EFS, in beta) on Claude Platform, Anthropic's Verification Portal (`portal.anthropic.com`) can ask how your company uses each linked organization and whether each one processes protected health information (PHI). Settle the answers in advance, because the answer about use can take effect immediately.

| Who uses the organization? | Choose | Traffic separation you can be asked to confirm |
| --- | --- | --- |
| Only your team uses Claude, such as for coding help | **Internal use** | Workspaces, within 2 weeks |
| People outside your business use your product or service | **Customer use** | User profiles, before you serve customers |
| Both | **Customer use** | User profiles, before you serve customers |

A free product still counts as Customer use, and so does a product whose end users cannot prompt the model.

For the mixed case, the portal can create or link a separate Internal use organization, and you then move internal traffic there. Creating and linking both result in a link between the two organizations that can't be undone.

Switching to Customer use ends access that is only for internal use and can block some requests. You can't switch back to Internal use yourself, nor remove a record that an organization doesn't process PHI; both cases go to Anthropic support. Support also handles some switches from Internal use to Customer use, for example for organizations whose company accepted the EFS terms and organizations with Cyber Verification Program access or any form of zero data retention.

The portal can also ask you to confirm that your company will respond to Anthropic's alerts within 48 hours, report back within 7 days, and use phishing-resistant multi-factor authentication.